**Q: My veloVI model finished training. What can I pull out of it, and where should the results be stored?**

Three outputs are extracted in the veloVI reference of the scvi-tools skill, part of the bio-research plugin in Anthropic's knowledge-work-plugins repository, and each call uses 25 samples. With `vae` as the trained `scvi.model.VELOVI` model and `adata` as the AnnData object:

```python
latent_time = vae.get_latent_time(n_samples=25)
adata.obs["veloVI_latent_time"] = latent_time

velocities = vae.get_velocity(n_samples=25)
adata.layers["veloVI_velocity"] = velocities

adata.layers["veloVI_expression"] = vae.get_expression_fit(n_samples=25)
```

Latent time, which is pseudotime from velocity, goes into `adata.obs` under `veloVI_latent_time`. The velocities and the expression states go into `adata.layers`, under `veloVI_velocity` and `veloVI_expression` respectively.